Every spring and autumn, an economics lecturer in Bologna refreshes a slide on how AI services are spreading across Europe. His row for Anthropic came from a single visit to the Claude Help Center, and he wonders whether that information was a one-off or whether it is worth checking again.

It is worth returning. Anthropic continues to monitor the number of average monthly active recipients of its services in the EU, and it will publish updated information at least every 6 months. That measure is an average over a six-month period, published under Article 24(2) of the DSA. A twice-yearly reminder to revisit the Help Center page "Designated Point of Contact for Users in the EU" suits that schedule. He should label each entry with its period: for the six months ending 31 October 2025, Anthropic concluded that the average fell well below the 45 million threshold in Article 33(1).